Members of a gym chain type a question into the app's help box, get an answer, ask a follow-up, and find that the bot treats it as an unrelated message. The product manager wants conversations in which the second reply takes account of the first.

She is describing a context-aware chatbot, and Anthropic has a guide for building one. The customer support agent guide is among its in-depth production guides for common use cases with Claude. It shows how to build intelligent, context-aware chatbots with Claude to enhance customer support interactions. That makes it the guide for her developers to follow when they replace the help box. It is distinct from the ticket routing guide, which deals with classifying and routing support tickets at scale.